**Finding a background sub-agent's full transcript in VS Code**

Anyone looking for every step that a background sub-agent took in VS Code will find the full transcript in `/tasks`, because the chat no longer streams those steps; a single status line beneath the Agent card stands in their place. Separately, mods can now draw in the chat panel when telemetry is off, when an LLM gateway is in front, or when the session runs on Microsoft Foundry, Google Vertex AI or Amazon Bedrock. Both updates shipped in the VS Code extension with Claude Code 2.1.304.